Lucía ships an open-source client library for the Model Context Protocol (MCP). She planned to put the new routing headers behind an off-by-default setting, treating them as a convenience for users who happen to run a load balancer.

SEP-2243, the MCP proposal created 2026-02-04, does not treat them as optional. It makes `Mcp-Method`, which mirrors the JSON-RPC `method`, and `Mcp-Name`, which mirrors `params.name` or `params.uri`, required for compliance with the MCP version in which they are introduced. When her library speaks that version over the Streamable HTTP transport, it must send `Mcp-Method` on every request and notification POST, and `Mcp-Name` on `tools/call`, `resources/read` and `prompts/get`. The SEP has Final status and is a historical record, so Lucía should look to the current MCP specification and its changelog for the authoritative rule.